Which company grants access, and where is the configuration done? For Claude workloads on Amazon Bedrock, AWS is the answer to both questions when the feature is Enterprise Frontier Safeguards (EFS). A project plan for turning it on should therefore list an access step with AWS and a setup step with AWS, and it should contain no task in the Claude Console. The Bedrock offering of EFS is a beta.